**How a move from Claude Design to claude.ai artifacts appears in the Compliance API feed**

Claude Design projects can be published as claude.ai artifacts through a migration run. The Compliance API activity feed, read with GET `/v1/compliance/activities`, describes such a move through several linked activity types.

The run itself opens with `design_systems_migration_started`, which records that a member started it. The activity carries a `design_systems_migration_id` such as "dsmg_01HX...", and every `design_project_artifact_published` activity that the migration causes repeats that value. The `project_types` array states which kinds of project the run covers, drawn from "design_system", "template" and "project". Activities recorded before that field existed show it empty.

At a HIPAA organization, a further activity can appear. `design_project_statement_accepted` records that a member was shown a statement about the move and then chose to move Claude Design projects to claude.ai artifacts. The `action` field holds what the member chose to do, and its values are "move" and "unspecified". The `statement_id` field, for example "one-2026-11", identifies which statement it was. A change in wording brings a new value, so two different IDs can point to two versions of the text.

Two optional fields tie the acceptance to the work that followed. `design_project_id` names the project where the member moved a single project, and it is absent otherwise. `design_systems_migration_id` names the migration that the member started or joined, using the same ID as that migration's `design_systems_migration_started` activity. A migration that never began has no started activity, so an ID on an acceptance does not always have a match in the feed.